For acting on alerts in a Grafana Cloud stack, Claude has tools named after the task each covers. Alert rules go with `alerting_manage_rules`, routing goes with `alerting_manage_routing`, and alert groups go with `get_alert_group`. These three alerting tools are among those that the Claude marketplace lists for the Grafana Cloud plugin.